**The SSH host field and login nodes**

The **SSH host** field of a Claude Desktop SSH connection identifies the remote machine where Claude Code runs. Some hosts lead to several machines, as a cluster's login nodes do. In that case, save the hostname of one specific machine in place of the shared name. Desktop then reconnects to the machine that is running your task when you come back after disconnecting.